A round trip, in standard tool use on the Claude API, is one full cycle: Claude calls a tool, the result lands in its context, Claude reasons about that result, and then it calls the next tool. The count grows with each sequential action, so reading a profile, looking up orders and checking inventory takes three round trips. Every one adds latency and tokens, even though most of the intermediate data is never needed again.